**I'm writing error handling for setting plugin installation settings. Is there an endpoint-specific error code to catch, and where in the response would I find it?**

Yes. Beyond the general HTTP errors that any Claude API method can return, Set Plugin Installation Setting (`POST /v1/organizations/plugins/{plugin_id}/installation_settings/{target}`) in the Claude Enterprise Plugins API can respond with HTTP status 403 and the code `sandbox_egress_restricted`. Look for it in the response body as the value of `error.details.error_code`, and match on that field as well as the status. Your handler should also expect 404 for a member-owned Plugin, and a retryable `503` when writes for the same Plugin arrive simultaneously.